# Troubleshooting: every transparency log endpoint returns `404`

**Symptom.** Your organization recently had Access Transparency enabled on Claude Platform. You call the transparency log endpoints of the Compliance API, and all of them answer `404`.

**Likely cause.** The log does not exist yet. Enabling Access Transparency does not create it immediately. Anthropic creates an organization's log when the first Access Transparency event is recorded for that organization after enablement, and before that moment `404` is the expected response from every transparency log endpoint.

**What to check**

1. *Is Access Transparency enabled?* The transparency log, a signed append-only record used to detect later changes to events, is part of Access Transparency. That feature is available to eligible customers, and Anthropic maintains a log for an organization once it is enabled.
2. *Has an event been recorded since enablement?* The log holds Access Transparency events, whose types are `anthropic_access` and `cmek_preserve`. After the log is created, each such event recorded for your organization is appended to it.
3. *Are you looking for a separate credential?* You do not need one. The log is read through the Compliance API with the key and scope you already use for the Activity Feed: a Compliance Access Key with `read:compliance_activities`.

**What you can prepare while waiting.** There is one log per organization, and its identifying origin string is known in advance:

```
axt.anthropic.com/<your organization UUID>
```

That origin stays the same for the whole life of the organization, so you can put it in your verifier's configuration now. Take the UUID from the Organization page in the Claude Console and build the string yourself instead of reading it from an API response.

**Beta caveat.** The transparency log is in beta. Endpoints and response shapes can change during that period, so allow for updates to your client.